To have the Claude API clear old tool results or earlier thinking blocks from a conversation, a request has to opt in, because context editing is still a beta feature. Opting in means sending a beta header with the API request, and its value is `context-management-2025-06-27`. With the Python SDK, a developer calls `client.beta.messages.create` and passes `betas=["context-management-2025-06-27"]` alongside the `context_management` parameter that lists the edits.